`oncall-handoff` is the skill in the claude-tag-oncall plugin for Claude Tag that runs at rotation change. It belongs in the team's Slack monitoring channel and works from an incident channel too. Normally it is a scheduled routine, so the report is waiting when the shift turns over, but it also runs on a manual ask. The skill builds the summary, posts it directly as the report, has the outgoing oncall correct it in place, walks the incoming oncall through the open items, and notes when they take over.